An IT technician at a plastics plant notices that one system's records carry modified dates two days later than today. At a glance that file looks like the newest one in the folder. The Claude for Manufacturing plugin's shared guidance says the opposite: "A timestamp from the future is not fresh, it is untrusted." When a source's created, modified or transaction dates fall after the run time, either its clock is ahead or its data was seeded wrong. Anthropic's file, `shared/absent-is-not-zero.md`, classes this as a critical freshness finding. The skill is told to name the source, give its latest such timestamp, and state no age or "as of" for it. One kind of future date is excluded: a due or promised date is a commitment and does not count as this finding.